# Configuration review: a draft authorization server connection for Claude Tag

A teammate drafted these values for Claude Tag's federated agent access, the feature that lets Claude connect to outside systems from Slack channels under the organization's agent identity. The API and the token endpoint share a host, and that host is among the **Allowed API hosts**.

```text
Token endpoint:    https://auth.example.com:8443/oauth2/token?tenant=main
Allowed API paths: /orders/
                   /reports/*
                   /files/a+b
                   /oauth2/token
```

**Token endpoint.** Two parts must go: the port `:8443` and the query `?tenant=main`. The field takes a full HTTPS URL with an optional path, up to 256 characters (current behavior, may change). It also disallows fragments, user names, passwords, spaces, and special characters. Gateway host rules apply to it, and any trailing slash is dropped.

**`/orders/`.** A path has to start with `/` and must not end with one. Write `/orders`.

**`/reports/*`.** The asterisk isn't a wildcard. It matches only a literal `*`, so this entry doesn't mean "everything under reports".

**`/files/a+b`.** The `+` is not allowed. A path also can't contain `%`, `?`, `#`, `;`, `@`, a backslash, spaces, non-English letters, `..`, `//`, or a part that ends with a dot (current behavior, may change).

**`/oauth2/token`.** This overlaps the token endpoint's folder, `/oauth2`, which no allowed path may do.

The list itself has to stay, since **Allowed API paths** are needed when an allowed host covers the token endpoint's host, and only then. It holds 1 to 32 entries of at most 256 characters each.

```text
Token endpoint:    https://auth.example.com/oauth2/token
Allowed API paths: /orders
                   /reports
```